**Setting a system prompt in Ruby takes an extra character**

A developer giving a Claude Managed Agents agent its system prompt might expect the Ruby keyword to be the plain word "system". Ruby's `Kernel` already defines methods called `system` and `send`, and the SDK avoids shadowing them by appending an underscore to both names. The prompt is therefore passed as `system_:`, and the send call is written `send_(`, throughout Managed Agents code in Ruby.

```ruby
agent = client.beta.agents.create(
  name: "Coding Assistant",
  model: :"claude-opus-5-6",
  system_: "You are a helpful coding assistant."
)
```